The `errors.jsonl` sidecar catches five kinds of failed attempt in a `/claude-api build-eval` run: an API error that persists after retries, a tool exception, a hit on the wall-clock ceiling (the hard limit on total time per case), a grader crash, and a served-model mismatch. None of them yields a scorable output from the Claude app, and none may be written to `results.jsonl`, the per-case score file. A row there at the `(case, rep)` key would make resume skip the attempt forever and would count broken plumbing as a model failure.